A runbook for the on-call team at a parking-app company has a blank step: "If the Claude budget call keeps failing, send Anthropic support ___." The developer filling it in is also reviewing the team's raw HTTP wrapper.

For the Spend Limits API, which Claude Enterprise organizations use to manage members' spend limits, the blank is the `request_id` from the response body. Errors follow the standard Claude API error shape, so the wrapper needs no special parser for these endpoints, but it should log that value so that someone can quote it later. The review should also confirm that every request carries the `anthropic-version` header, together with the Enterprise Admin API key in `x-api-key`. Anthropic's SDKs and the `ant` CLI send `anthropic-version` automatically, whereas cURL commands and hand-written clients like this wrapper must add it to each call.